A Claude-powered meeting-notes app once assigned an action item to someone who wasn't in the meeting. The developer, embarrassed, wants to rebuild the entire prompt around attendee names and paste the offending transcript in as a warning.

Rewriting a whole prompt around a pattern from one failure is the most common way to make an eval score go down. In hill-climbing, the loop of reading failures, changing the app and re-running the eval, a proposed change follows three rules. It cites the traces that motivate it. It describes the behavior, such as assigning tasks to people who were only mentioned, without pasting the failure's content into the prompt. And its size matches how many cases show that behavior.

So he first counts the train cases, the ones he is allowed to read, that have the same problem. A lone vivid example does not justify a rewrite.